**Same prompt, byte for byte, new model. How many tokens should I expect on Claude Haiku 5.5 if it was about 10,000 on Claude Haiku 4.5?**

Somewhere around 13,000, but treat that as an estimate. Claude Haiku 5.5 uses a newer tokenizer (the component that divides text into tokens), shared with Claude 4.7 and later models, and it turns the same input text into approximately 30 percent more tokens than Claude Haiku 4.5 does. The 30 percent figure is approximate: the content of the prompt determines the exact increase, so yours may land above or below 13,000. Recount the prompt for Claude Haiku 5.5 before relying on a number for `max_tokens` or a cost estimate.